**How to set up the Python environment for the Claude, Voyage AI and Pinecone RAG agent**

These steps reproduce the setup of the Claude Cookbook tutorial "Claude RAG agents with LangChain v1" (March 14, 2024), which builds a retrieval-augmented generation (RAG) agent in a notebook. The notebook ran on Python 3.10.12.

**Step 1: install the pinned packages.** Every dependency is fixed to an exact version, including LangChain 0.1.11 and version 0.19.1 of the `anthropic` Python package.

```
%pip install -qU \
langchain==0.1.11 \
langchain-core==0.1.30 \
langchain-community==0.0.27 \
langchain-anthropic==0.1.4 \
langchainhub==0.1.15 \
anthropic==0.19.1 \
voyageai==0.2.1 \
pinecone-client==3.1.0 \
datasets==2.16.1
```

**Step 2: collect three API keys.** Claude, Voyage AI and Pinecone each need their own key. Replace the placeholders with your values.

```python
ANTHROPIC_API_KEY = "<YOUR_ANTHROPIC_API_KEY>"
PINECONE_API_KEY = "<YOUR_PINECONE_API_KEY>"
VOYAGE_API_KEY = "<YOUR_VOYAGE_API_KEY>"
```

**Step 3: connect to Voyage AI.** An embedding is a vector representation of a piece of text. The `embed` object produces these vectors with the `voyage-2` model, and it takes its key through the `voyage_api_key` argument.

```python
from langchain_community.embeddings import VoyageEmbeddings
embed = VoyageEmbeddings(voyage_api_key=VOYAGE_API_KEY, model="voyage-2")
```

**Step 4: connect to Pinecone.** Pinecone is the vector database that will hold the embeddings. The installed package is called `pinecone-client`, but the import name is `pinecone`, and the client's key argument is `api_key`.

```python
from pinecone import Pinecone
pc = Pinecone(api_key=PINECONE_API_KEY)
```

After these four steps, two of the three keys are in use. `ANTHROPIC_API_KEY` belongs to Claude, which acts as the agent's language model rather than as part of the embedding or storage layer.